`openssl` 1.1.1 or newer becomes a required tool once an operator decides to generate the CA and server certificate for a Claude Platform MCP tunnel (research preview) personally. The same operator registers the CA in the Claude Console, takes the tunnel token from there, and hands the credentials to the cluster as Kubernetes Secrets. The tunnel itself must already exist in the Console, with its token and domain recorded. In Anthropic's Helm chart, this workflow is manual provisioning.